**You saved the bucket, but did the save work?**

Hold real traffic and contact your Anthropic account team in two cases after selecting a customer-owned bucket for Enterprise Frontier Safeguards (EFS, in beta) in the Claude Console: a repeat save isn't possible, or it didn't fix the result. The repeat save is a click on **Save** for the workspace on the **Data retention** page, and no edits are needed. The result to check is in the workspace's side panel on the **Workspaces** page, where a working save makes **Case review by** show **My organization**.